**Making a Bedrock session start on a `global.` model**

Left to choose from AWS's model list, Claude Desktop v19.39161.7 (2026-12-21) preferred a current model that has a geographic profile like `eu.` over one available only as `global.`. This preference covered new Amazon Bedrock sessions on third-party deployments that had no saved model and no administrator-defined model list. An administrator who wants sessions to begin on the `global.` model overrides the order by setting `inferenceModels` and putting that model at the top of the list.